Workspace rate limits on Claude Platform restrict a workspace's requests per minute, input tokens per minute, or output tokens per minute. To set them in the Claude Console, open the Rate limits page at `platform.claude.com/spending/rate-limits`, select the workspace from the **Workspace** dropdown menu, and click **Edit** next to the model whose limits you want to change.